A duplicate key, Class 8 in the Claude for Manufacturing data-consolidate reference, is a key that appears more than once where it should be unique. The reference says it points to one of three situations. It may be a genuine duplicate that needs deleting. It may be a corrected record that was appended rather than replaced, so the old and new versions both remain. Or two systems may be using the same number space for different things.